**Q: What were TRY's plans for Claude going forward?**

When Anthropic's case study on TRY was written, the Norwegian communications group, a Claude Enterprise customer, envisioned three directions: deeper integration of Claude with other tools and platforms, custom AI agents for specialized workflows, and exploration of multimodal applications involving text, image and potentially audio. Those were intentions. Other efforts were described as under way: TRY was creating new AI-powered service offerings for clients, developing educational resources to help clients navigate AI implementation themselves, and continuing to expand AI literacy programs across all teams.